Classic projects stay where they are when a Claude Team or Enterprise organization turns on the new version of projects, which is in public beta. Classic and new projects show in the same list. A user can still create a classic project by turning off Project coordinator in the New project dialog in chat or Cowork. That option is on by default when Projects is on for the organization.